**Q: Our official brand book is three years old and nothing has replaced it. Will the Brand Voice plugin throw it out for being too old?**

No. In the discover-brand skill of Tribe AI's Brand Voice plugin, an official brand book fits the AUTHORITATIVE category (official, approved brand documentation), and that category has no hard recency cutoff. Official brand guides remain valid regardless of age, with one condition: they lose that standing when explicitly superseded by a newer version. The 12-month cutoff that filters operational, conversational and contextual material does not apply to them. Soft recency scoring is a separate mechanism, and it gives a score of 0.1 to anything older than 2 years.